No Kubernetes exists at a community radio station, only a Linux server in the equipment closet that hosts the playlist archive. The volunteer developer who wants Claude to search that archive worries that a cluster is a prerequisite.

A new MCP tunnel stack for Claude Enterprise, the software you deploy for the tunnel, can go on a Linux host with Docker Compose, which fits the station. The full set of deployment methods is:

- Helm
- Argo CD
- `kubectl apply`
- Kustomize
- Docker Compose on a Linux host

For a new install, follow the setup instructions for the chosen method from their start. The method can also constrain the certificate option. Deploying with `kubectl apply` or Kustomize requires your own server certificate, which you issue and renew for the stack's proxy. That condition doesn't come from Docker Compose.